Gardeners using a planting-advice app keep getting answers drawn from seed-seller ads and from climates on another continent, and some fetched pages are enormous. The developer has been fighting this with prompt lines such as "only use university extension sites."

The app runs on Claude Managed Agents (beta, header `managed-agents-2026-04-01`), where these limits belong in the tool configuration. The built-in toolset `agent_toolset_20260401` has a `configs` array with per-tool entries, and the `web_search` and `web_fetch` entries accept extra settings beyond `enabled`. Domain lists control which sites the two tools can reach. A cap on fetched content limits how much comes back. A search location localizes results to the gardener's region.

These two web tools are not available on Amazon Bedrock. There, an agent can search the web with AWS's Web Search Tool through Amazon Bedrock AgentCore Gateway.